Three valid messages plus one malformed event, sent together while creating a Claude Managed Agents (beta) session, produce no session at all. The platform does not create the session with the three good messages. It rejects the create request in its entirety as soon as any event is invalid. This follows from the all-or-nothing validation of `initial_events`, the list of events that seeds a session at creation.